**Why gateway limits may be missing in Claude Desktop**

When an LLM gateway's limits don't appear in Claude Desktop, the cause can be the way users authenticate. The app never asks for limits if the user has a static API key or the `x-api-key` auth scheme. With a credential helper or with single sign-on through the identity provider, a version older than 19.56994.0 lacks support. If limits are visible under **Settings > Usage** but no notice shows above the message box, the setup may be a pre-19.56994.0 version with sign-in run by the gateway itself.